Code that reads only the body of a Claude API error response can still tell which request failed. From August 19, 2025 onward, error response bodies contain the request ID directly. This change supplemented the existing way of getting the value, which is to read the `request-id` header, and did not replace that header.